A recipe app sends plain Messages API requests with only `model`, `max_tokens`, and `messages`. After moving from Claude Haiku 4.5 to Claude Haiku 5.5, its developer notices a `thinking` content block ahead of the answer in some responses, although she never asked for reasoning.

This is the default for the new model. On the Claude API, four models have thinking on by default: Claude Sonnet 5.5 (`claude-sonnet-5-5`), Claude Haiku 5.5 (`claude-haiku-5-5`), Claude Opus 5 (`claude-opus-5`), and Claude Sonnet 5 (`claude-sonnet-5`). When a request omits the `thinking` parameter, these models use adaptive thinking, the mode in which Claude determines when and how much to think. Claude Haiku 4.5 thinks only when `thinking` is set, which explains the difference.

Omitting the parameter therefore doesn't turn thinking off on Claude Haiku 5.5. She can keep the default, or send `thinking: {"type": "disabled"}` at `high` effort or below.